**Pre-launch checklist: putting a web-research agent on a schedule with Claude Managed Agents**

This checklist is for a team whose agent reads a few vendor sites with the `web_search` and `web_fetch` tools and should do so on a recurring basis. Managed Agents is a beta feature, so raw HTTP calls carry `anthropic-beta: managed-agents-2026-04-01`.

1. **Confirm that a scheduled deployment fits.** A deployment, identified by a `depl_` ID, runs an agent on a recurring cron schedule. Every firing creates a session.

2. **Check the environment's networking mode.** Under `limited` networking, `allowed_hosts` governs the two web tools, so the vendor hosts belong on that list. With `unrestricted` networking, or in a self-hosted environment, the environment does not limit those tools.

3. **Set per-tool rules on the agent.** Whichever environment type is in use, the agent toolset accepts `allowed_domains` or `blocked_domains` for each web tool. If the agent only fetches known pages, `enabled: false` switches `web_search` off.

4. **Create the deployment.** Send `POST /v1/deployments` (CreateDeployment). Later configuration changes go to `POST /v1/deployments/{deployment_id}` (UpdateDeployment).

5. **Try it without waiting for the schedule.** `POST /v1/deployments/{deployment_id}/run` (RunDeployment) triggers a run immediately, marked `trigger_context.type: "manual"`. The call is also accepted while a deployment is paused.

6. **Read the outcome.** Manual and scheduled trigger attempts alike write a `deployment_run` record with a `drun_` ID. The record holds one of two things: the `session_id` of the session that was created, or an `error.type`. If it holds a `session_id`, inspect that session to see whether the agent reached the vendor sites.